The join (attendee) pattern for Zoom's Android Meeting SDK, as documented in the partner-built Zoom plugin in Anthropic's knowledge-work-plugins repository, opens with three steps in a set order. First, the backend creates a short-lived SDK signature/JWT (JSON Web Token). Second, the app initializes the SDK and verifies that the init callback reported success. Third, the app executes the join with a normalized meeting number plus the passcode.